**Briefing: preparing a Claude Code plugin for distribution**

*Subject.* The `/plugin-dev:create-plugin` command, part of Anthropic's plugin-dev plugin in the anthropics/claude-plugins-official repository, guides the construction of Claude Code plugins. Phase 7 (Testing & Verification) confirms that a plugin works correctly in Claude Code. Phase 8 (Documentation & Next Steps) has a different goal: a plugin that is well documented and ready to distribute.

*README review.* Claude checks for five elements: overview, features, installation, prerequisites and usage. Three additions depend on what the plugin contains. Plugins that use MCP (Model Context Protocol servers for external services) need their required environment variables documented. Plugins with hooks, which automate actions on events, need an explanation of hook activation. Settings call for configuration templates.

*Marketplace entry.* This step applies only if the user is publishing. Claude then shows how to add the plugin to marketplace.json, helps draft the marketplace description, and proposes a category and tags.

*Practices already applied.* By Phase 8 the plugin should reflect the best practices that the workflow follows in every phase. Skill descriptions are written in the third person and carry strong trigger phrases, while skill bodies use the imperative form and address their instructions to Claude rather than to the user. The `${CLAUDE_PLUGIN_ROOT}` variable is used for portability. Progressive disclosure keeps skills lean, with detail placed in references and examples. Design is security-first, which the workflow spells out as HTTPS and no hardcoded credentials.

*Output.* The phase ends with a complete, documented plugin ready for use or publication.